A developer at an architecture firm builds a weekly timeline of what happened in the firm's Claude Console organization. Events arrive, yet no one ever seems to sign in or change groups.

The firm's organization is linked under a Claude Enterprise parent, which centralizes identity, SSO, and SCIM. The linked organization has Enterprise Frontier Safeguards, so its own Compliance API is on, but the parent's is off. Members' sign-ins and group changes belong to the parent organization, and such activities go unrecorded while the parent's Compliance API is off.

Turning on the Compliance API for the parent changes two things. Activity recording begins for every linked organization, which includes the firm's siblings. A key for the parent organization can also read the firm's activities from then on, including those recorded earlier, when only the firm's own Compliance API was running.